Sensitive data from employment records, health programs and children's services made values alignment matter when one nonprofit evaluated how to scale AI use responsibly, even though not all of that data touches AI tools. "We work with children, health data, and government contracts," explained Devan Seamans, its Head of Marketing and Technology. Seamans credited Anthropic's approach to safety, along with the enterprise controls Anthropic has invested in, for the confidence to build on the platform. The nonprofit, YMCA South Australia, selected Claude.